**The two-skill loop at Warp**

Warp, an AI-powered terminal and agentic development environment built on the Claude Platform, improves its agents with an architecture made of two skills and a layer of human feedback between them. A skill encodes knowledge in a file, so the instructions stay out of the raw prompt. Founder Zach Lloyd calls it "something the agent can simply look up in the course of doing its job."

The first skill, called the inner or base skill, contains the functional domain knowledge and instructions. Code review shows it at work: a pull request (PR) is opened, and Warp's code agent uses the base skill and context to write its review. People then respond to that review.

The second skill, called the outer or improver skill, functions as an observer agent. It runs on a schedule rather than once per task. On each run it pulls the human feedback that has accumulated, compares the agent's suggestions with the human responses, and proposes a small, focused edit to the base skill.

The file format matters at this step. According to the August 26, 2026 claude.com article on Warp, agents are extremely good at updating skills because skills are plain files. A proposed edit can be reviewed, approved and merged in a normal PR/code-review workflow, and after the merge the next run of the inner skill inherits the improvement.

The Warp team recommends spending extra effort on the improver, since improver skills are very reusable across use cases. Lloyd says that outside of the domain-specific knowledge component, "the improver skill for a code review agent is not that different from the improver skill for any other agent."